Having just moved to a new employer, a product counsel worries that an AI-drafted risk memo will rate everything the same way regardless of the company involved.

The `feature-risk-assessment` skill in the Product Counsel plugin (`product-legal`), from Anthropic's `claude-for-legal` repository, addresses this with a calibration check. Before finalizing, it compares the assessment with the Risk calibration section of this file:

```
~/.claude/plugins/config/claude-for-legal/product-legal/CLAUDE.md
```

The check asks whether the assessment is calibrated to this company or is generic. It should reflect the actual regulatory posture, litigation history and risk appetite captured in the practice profile. The skill's example is that a risk rated "High" at a company under a consent decree might be "Medium" at one that isn't. The plugin builds its calibration table during the cold-start interview on first run, from ten past launch reviews.